# The shape of a Messages API request

The Claude Messages API is reached with `POST /v1/messages`. A client sends a structured list of input messages, which can hold text, images or both, and the model writes the next message in the conversation. The endpoint serves one-off questions as well as stateless multi-turn conversations, in which the client supplies the earlier turns in each request.

Those turns go in the `messages` body parameter, an array of objects that each have a `role` and a `content`. One request can hold up to 100,000 messages. Claude models are trained on turns that alternate between `user` and `assistant`, and when a request contains several turns in a row with the same role, the API merges them into one turn.

```json
[
  {"role": "user", "content": "Hello there."},
  {"role": "assistant", "content": "Hi, I'm Claude. How can I help you?"},
  {"role": "user", "content": "Can you explain LLMs in plain English?"}
]
```

The `content` value comes in two forms: a plain string, or an array of content blocks that each declare a `type`. The string is an abbreviation for an array holding one `"text"` block, so `"Hello, Claude"` and `[{"type": "text", "text": "Hello, Claude"}]` mean the same thing.

A system prompt can be supplied through `system`, a parameter at the top level of the request body.

The length of the reply is bounded by `max_tokens`, a number of at least 0 that sets how many tokens can be generated before generation stops. It is a ceiling, and the model can finish below it. The largest value that `max_tokens` accepts differs from one model to another.